**Our Workspace shows `human_review` as `disabled`. That alone means Anthropic's human review is off for good, right?**

Not by itself. In the Claude API's `BetaWorkspace` object, `inference_data_privacy.human_review` has a `type` that is either `"disabled"` or `"enabled"`. Human review is off only while two conditions hold together: the setting is `disabled`, and Anthropic's approval stands. If either stops being true, review is no longer off.

Approval also matters when you set the value. A Create Workspace request that turns human review off without Anthropic's approval for the organization fails with the error code `approval_required` (HTTP 400). The `inference_data_privacy` object is returned only when you send `efs-2026-10-01` in the `anthropic-beta` header, and `human_review` appears only if that feature is enabled.